Marisol, a night-shift baker, uses Claude to plan recipes. One evening she typed out how hopeless she had been feeling, and a notice offering help appeared. She wondered what it was actually offering and whether it meant calling someone.

That notice was one of Claude's crisis support resources, which can show up in a banner or within Claude's responses. They come in two kinds. Crisis helplines let her talk with a trained person by phone, text, or chat at any time of day. A digital safety plan is a short, personal plan she would write herself for getting through moments when thoughts of suicide or self-harm come up. If she were in immediate physical danger, she should instead contact emergency services (911 in the US and Canada, 112 in much of Europe) or go to the nearest emergency room.